**`default_headers` applied to `anthropic-version` (Anthropic Python SDK)**

`default_headers` sets headers for all requests on a client, and it can replace `anthropic-version`. That is seldom something to write by hand, because the Anthropic Python SDK automatically sends the header with the API version for its own major version. The per-request equivalent is `extra_headers={"anthropic-version": "My-Custom-Value"}`. Overriding default headers might result in incorrect types and other unexpected or undefined behavior in the SDK.

```python
from anthropic import Anthropic

client = Anthropic(
    default_headers={"anthropic-version": "My-Custom-Value"},
)
```